A podcast show-notes service picks its cloud per customer, and its developer assumed that one model string would reach Claude Opus 4.7 everywhere. Before adding Amazon Bedrock customers, he needs to know whether that assumption holds.

It holds on five platforms and breaks on two. Claude Opus 4.7 has a platform-specific model ID:

| Platform | Model ID |
| :-- | :-- |
| Claude API | `claude-opus-4-7` |
| Claude Models on Google Cloud (Google managed) | `claude-opus-4-7` |
| Claude Models on Google Cloud (Anthropic managed) | `claude-opus-4-7` |
| Microsoft Foundry | `claude-opus-4-7` |
| Claude Platform on AWS | `claude-opus-4-7` |
| Amazon Bedrock | `anthropic.claude-opus-4-7` |
| Amazon Bedrock (bedrock-runtime) | `global.anthropic.claude-opus-4-7` |

Claude Platform on AWS keeps the plain ID even though it is an AWS offering. Only the two Amazon Bedrock entries add prefixes: `anthropic.` for Amazon Bedrock and `global.anthropic.` for bedrock-runtime.